**Q: I read that Claude's JSON outputs cache the schema. Setting `strict: true` on a tool is a different feature, so I assume the data retention terms are different too?**

They are the same. Strict tool use, which you turn on with `strict: true` on a tool, runs through the same grammar pipeline as the rest of structured outputs, so one set of terms covers both.

Structured outputs has qualified eligibility for zero data retention (ZDR). Neither your prompts nor Claude's outputs are stored. The one thing that gets cached is the JSON schema, and it stays for up to 24 hours since its last use, so the period is measured from the latest use rather than the first. Restrictions apply to Covered Models, so the eligibility isn't unconditional across every Claude model.